**Which strings can name a model in a custom `/model` row**

An alias like `opus`, an Anthropic model ID, and a provider-format ID from Amazon Bedrock, Google Cloud's Agent Platform, Microsoft Foundry or an LLM gateway are all valid for Claude Code's `--model` flag. The same strings work when you add rows to the `/model` picker, because Claude Code passes them through as written. They go in the `model` field of a `modelPicker` row, a setting that needs v2.1.242 or later. Renaming a row through `label` alters what people see in the picker while the model that runs stays the same.

```json
{ "modelPicker": { "options": [ { "model": "opus", "label": "Opus (production)" } ] } }
```